Late in exam month, a flashcard generator begins logging "rate limited" on every request, even though traffic is light. Its Python code treats each HTTP 429 from Claude's Messages API as too many requests.

A 429 has more than one meaning. The Messages API also uses that status when the monthly spend cap has been reached, and the response then carries the error code `enforced_spend_limit_reached`. The Python SDK has a class for this code, but `anthropic.RateLimitError` catches the same error if its branch comes first. With the latest SDK version, the order should be:

```python
try:
    client.messages.create(
        model="claude-opus-5-6",
        max_tokens=1024,
        messages=[{"role": "user", "content": "Make five biology flashcards"}],
    )
except anthropic.EnforcedSpendLimitReachedError as e:
    print("Monthly spend cap reached:", e.api_message)
except anthropic.RateLimitError as e:
    print("Rate limited. Request ID:", e.request_id)
```

The second branch is now left with any other 429.